Copying a per-tool entry from the agent toolset into an MCP (Model Context Protocol) toolset in Claude Managed Agents can carry over fields that don't belong there. An MCP entry has no `type` and none of the `web_search` / `web_fetch` web settings. Three fields remain: the bare tool `name` that the server reports, `enabled` and `permission_policy`. They are enough to expose only selected tools, by marking those `enabled: true` in `configs` while `default_config: {enabled: false}` on the `mcp_toolset` disables the rest.